A junior accountant in her first week with TRES Finance has been asked to pull numbers for tax preparation, and she cannot tell which report holds them or where to look once it is open.

That question is what the `tres-report-advisor` skill answers. It ships in the TRES Finance plugin, the official TRES Finance plugin for Claude Code, and recommends the right TRES Finance report for a goal: month-end, audit, tax or reconciliation. Beyond naming the report, it points users to the right tabs, columns and export API types. It differs from the plugin's `tres-report-analyzer` skill, which examines an XLSX report export that has already been produced and uploaded.